**`RUN_FULL_EVAL` and the evaluation cell of `guide.ipynb`**

`RUN_FULL_EVAL` controls how much the evaluation cell does in `guide.ipynb`, the notebook of the content policy enforcement cookbook in Anthropic's claude-cookbooks repository. By default the cell runs only 2 samples per domain, a limit chosen to keep it cheap. A domain here is one of the three kinds of content the cookbook works through: ad creatives, product listings, and comments and reviews. Setting the value to 1 produces the full evaluation table:

```
RUN_FULL_EVAL=1
```